Nobody had deployed anything to the smart-home assistant that week, yet some ongoing chats on Claude Opus 5.6 began returning a "bound to a different conversation" 400 error. The assistant controls lights through a vendor's server using the MCP connector, and the vendor had just added a tool for ceiling fans.

A remote change like this can trip the prefix check. On Claude Opus 5.6, sending a thinking block back makes the Claude API confirm that the `system` prompt, `tools`, and earlier messages haven't changed. When the MCP connector is used without a pinned list, a change to the server's tools can fail that check, even though the app's own code edited nothing.

The remedy is to pin MCP tool lists, a beta feature, as part of preparing the assistant for Claude Opus 5.6.